**Messages from a cloud session into a session that requires a trusted device**

A Claude Code cloud session has no device, which matters when it sends a message to another of the same user's sessions that requires a trusted device. The server handles this by checking that the sender, too, is a session that requires a trusted device. Once the message is accepted into the receiving session, the Compliance API activity feed (`GET /v1/compliance/activities`) logs the event under the type `ccr_cross_session_message_accepted`.